**Q: I run a multi-tenant MCP server over Streamable HTTP. If a request's header carries a tenant ID, I just hand over that tenant's data, right?**

The header is not enough. MCP SEP-2243 (created 2026-02-04), which mirrors tool parameters into HTTP headers, says a header value that implies access to a specific resource, such as a tenant ID or region name, MUST be independently verified against the authenticated user's permissions before you grant access. It adds a second limit: header values MUST NOT be the sole basis for elevated privileges without server-side enforcement of rate limits and quotas. Both rules exist because an LLM or a malicious client may influence those values. The proposal is Final and does not reflect later protocol changes; the current specification governs.